**Design note: an internal tool for Claude Enterprise spend limit increase requests**

*Purpose.* Admins need one screen for deciding on members' requests for a higher usage credit limit. The tool uses the Claude Enterprise Admin API, which is in public beta and requires an Enterprise plan with usage credits enabled.

*Where requests come from.* The tool has no "new request" form, because the API offers no way to create one. A spend limit increase request starts when a member clicks "request more usage" in claude.ai.

*Endpoints used.* The screens map to the four endpoints of the increase requests resource:

| Action | Endpoint |
|---|---|
| Show queue | `GET /v1/organizations/spend_limit_increase_requests` |
| Show one request | `GET /v1/organizations/spend_limit_increase_requests/{id}` |
| Approve | `POST /v1/organizations/spend_limit_increase_requests/{id}/approve` |
| Deny | `POST /v1/organizations/spend_limit_increase_requests/{id}/deny` |

*Decision context.* Requests with status `pending` are waiting for an admin. They normally carry `spend_summary`, a live view of the member's current effective limit and period-to-date spend, which the tool displays beside the buttons. The field may be null when it couldn't be computed, so the screen needs a "summary unavailable" state and must not assume the object exists.

*Request budget.* The limit is 60 requests per minute for the whole organization, pooled across these four endpoints and the four spend limits endpoints. Anything beyond it gets 429 Too Many Requests. Queue refreshes and admin clicks therefore pass through one shared throttle, with headroom left for other scripts that read or write spend limits.

*Query building.* One helper serializes list parameters in bracket notation, emitting the name with `[]` once for each value, as in `user_ids[]=user_01AbCdEfGh&user_ids[]=user_01JkLmNoPq`.